The header value `task-budgets-2026-03-13` switches on task budgets, a beta feature of Claude Platform. It applies on the first-party Claude API, Claude Platform on AWS, Google Cloud Vertex AI and Microsoft Foundry. Amazon Bedrock is the exception among the five platforms: it does not support task budgets, so code written for Bedrock needs a different approach or the first-party Claude API.